An engineer on a machine learning team, Kwame, wants Claude Code never to use its notebook editing tool, wherever the notebooks live. He started listing folders one by one, with rules like `NotebookEdit(experiments/**)`, and none of them had any effect.

Claude Code accepts a rule with a path other than `*` for `Write`, `NotebookEdit`, legacy `MultiEdit`, `Glob` or `Grep`, but it doesn't match file operations against it. When the goal is to cover every use of one of these tools regardless of path, the rule should contain only the tool name, with no parentheses:

```json
{
  "permissions": {
    "deny": ["NotebookEdit"]
  }
}
```

A bare `Write`, `MultiEdit`, `Glob` or `Grep` works the same way. If Kwame later wants to protect particular folders instead of a whole tool, he should use `Edit(path)` for editing tools and `Read(path)` for searching tools.